**Which Zoom Virtual Agent samples were checked for the Claude Zoom plugin?**

Two Zoom repositories on GitHub, zoom/virtual-assistant-android-sample and zoom/virtual-assistant-iOS-sample, were validated as sample code for Zoom Virtual Agent. The record of that check is the Samples Validation reference inside the virtual-agent skill of the Zoom plugin. That plugin helps Claude plan, build and debug Zoom integrations, and it lives among the partner-built plugins of anthropics/knowledge-work-plugins at this path:

```
partner-built/zoom-plugin/skills/virtual-agent/references/samples-validation.md
```